**A 200 status on a failed Claude API stream**

Seeing status 200, or no status, on an SDK error is expected when the error arrived as an event within a stream. With no error status to go on, classes such as Python's `RateLimitError` or `OverloadedError` don't match it, and error-code classes such as `EnforcedSpendLimitReachedError` don't either. Catch the class your SDK uses for stream events (`APIStatusError` in Python, `SseException` in Java) and branch on the error's `type`.

```python
try:
    ...  # read the stream
except anthropic.APIStatusError as e:
    if e.type == "overloaded_error":
        ...
```